**`text_stream` or looping over the stream itself?**

*Reading through a colleague's Claude code: one function does `for text in stream.text_stream`, another does `for event in stream`. Same `stream` object! Why two styles?*

The object that `client.messages.stream()` gives you in the Anthropic Python SDK supports both, for different needs. `stream.text_stream` yields the response text, which suits code that only displays the answer. Iterating the stream directly yields typed events, which you need when the code must distinguish the kinds of content Claude may return: text, thinking blocks or tool use.

```python
with client.messages.stream(
    model="claude-opus-5-6",
    max_tokens=64000,
    messages=[{"role": "user", "content": "Review this plan"}]
) as stream:
    for event in stream:
        if event.type == "content_block_start":
            print(event.content_block.type)
```

Your colleague's first function probably just shows text, while the second has to treat each kind of content differently.